**Q: We have no research budget. Can we learn anything useful from what people say online about competing products?**

Yes. Anthropic's Founder's Playbook says Claude Code can synthesize customer reviews across G2, Capterra, Reddit, and the App Store to surface recurring complaints and unmet needs, and it calls this "essentially free qualitative research on your competitors' customers." The accompanying exercise has you direct Claude Cowork to synthesize competitor reviews from your key sources and pick out the top complaints that existing solutions haven't resolved. If your hypothesis addresses one or more of them, the guide counts that as strong evidence of problem-solution fit, meaning that you are solving a real problem for real people. If it addresses none, the guide says that is worth knowing as well.